**Q: We never picked a model for Claude Tag at any level. I'm guessing Claude just falls back to a default in our Slack channels?**

Your guess is right. When no settings level sets `model`, Claude uses the product's default model.

If one or more levels do set it, the nearest settings level that sets it decides. The value does not have to be an exact model identifier: the `model` setting (String) of a Claude Tag Slack channel holds either a model identifier or the name of a model line. In Terraform, you can read it under `items.settings` of the `anthropic_beta_claude_tag_slack_channels` data source in the `anthropics/anthropic` provider, where it is read-only.